What the Claude apps gateway does with an id_token that has no `email` claim depends on one setting. If `allowed_email_domains` isn't configured, the developer gets a session, and that session has no email attached. If it is configured, the token exchange with the identity provider fails and the sign-in is rejected. The gateway log records that second outcome as `id_token missing email claim`, after `token exchange failed request_id=<id>:`.